A logistics company already has a Claude organization with a verified domain, single sign-on, and users synced from its directory. Devin, the identity engineer, dreads rebuilding all of it for a rollout that routes Claude Desktop to the company's own inference provider.

He can skip the rebuild. When he asks his Anthropic representative for the Enterprise Admin Console, which hosts Claude Desktop 3P configuration in a new Claude Enterprise organization, he names the existing organization's Primary Owner. The new organization then uses the same single sign-on connection, SCIM directory, and verified domains. Nothing changes in the existing organization.

The order matters for a company that wants several new organizations: verify the Primary Owner's email domain in the first organization, and only then ask for the next one.